The rendering workers of an animation studio live in an AWS VPC (virtual private cloud), and a new step asks Claude to write shot descriptions. The infrastructure engineer reaches other AWS services through endpoints inside the VPC and wants Claude connected the same way. The creation form asks for a service name that he does not know.

Claude Platform on AWS, the Anthropic-operated service accessed through an AWS account, supports AWS PrivateLink. He creates an interface VPC endpoint in his workspace's AWS region, following the AWS procedure for interface endpoints. The endpoint service name has this format:

```text
com.amazonaws.{region}.aws-external-anthropic
```

His workspace is in `us-east-2`, so he enters:

```text
com.amazonaws.us-east-2.aws-external-anthropic
```

The workspace's region decides both the value of `{region}` and where the endpoint is created. The service name differs from the base URL hostname, `aws-external-anthropic.{region}.api.aws`, which the workers continue to call.